**`inferenceCredentialHelperArgs`, `inferenceFoundryBaseUrl` and `scheduledTasksEnabled` (Claude Desktop)**

`inferenceCredentialHelperArgs` is a string array of helper script arguments, `inferenceFoundryBaseUrl` is a string with the Azure AI Foundry base URL, and `scheduledTasksEnabled` is a boolean that allows scheduled tasks. All three are MDM keys, for plist or registry deployment, that first shipped in Claude Desktop v2.110.0 (2026-09-15). Deployments that use a local file or bootstrap remote configuration write them in JSON:

```json
{
  "inference": {
    "credential": {
      "args": ["<string>"]
    },
    "baseUrl": "<string>"
  },
  "workspace": {
    "scheduledTasksEnabled": "<boolean>"
  }
}
```